**My agent mostly reads web pages and uploaded documents. I've been assuming that means a sandbox isn't optional. Correct?**

Correct. Anthropic's guide "Zero Trust for AI agents" says sandboxed execution "should be considered mandatory rather than aspirational" for agents that process web content, documents or any other untrusted input. Sandboxing here means running the agent in a container with restricted capabilities and with limited mounted volumes and network access. The reason it matters is containment: a sandbox constrains what a compromised agent can reach, even within that agent's own identity boundary. The guide lists per-agent sandboxing under its Enterprise tier, but it also calls sandboxing table stakes for any agent handling untrusted input.